A mixed `tool_use` response in the Claude Messages API holds client tool calls (run by your code) alongside a server tool call that hasn't run. Without Resumable Messages (beta), the follow-up has three parts. Append the response's `content`, unmodified, as an `assistant` message after the earlier messages. Add a user message made only of `tool_result` blocks, one per client `tool_use` block and none for the waiting call. Send the same `tools` array, which keeps the server tool defined. The user message looks like this:

```json
{
  "role": "user",
  "content": [
    {
      "type": "tool_result",
      "tool_use_id": "toolu_01PjgRJLbXrXEMZwDNYLnBqk",
      "content": "Linux demo-host 6.8.0-52-generic x86_64 GNU/Linux"
    }
  ]
}
```